**One of the tools in my Claude agent writes to our production database, and I can't easily mock it. Skip the effort comparison, or just run it carefully?**

Neither. Replaying sample requests in an effort sweep executes whatever tools those requests call, once per effort level, so a tool that mutates real state needs handling before you start. The preferred options are pointing the replay at a scratch environment or stubbing the mutating tools. When neither is possible, restrict the sweep to the requests that are safe to replay, such as those that only read, and say in your results that the sample was limited this way. No effort measurement on the Claude API justifies a write to production.